An Excel file created or modified with the Python library openpyxl contains its formulas as strings, with no calculated values behind them. openpyxl keeps a formula such as `=SUM(A1:A10)` intact but never evaluates it, so a separate step has to compute the results. In the excel-demo of the anthropics/claude-agent-sdk-demos repository, the xlsx skill provides a script for that step. Its usage is `python recalc.py <excel_file> [timeout_seconds]`, where the timeout is optional, and a typical call is `python recalc.py output.xlsx 30`. The script's name is `recalc.py`.